**Q: My Claude Managed Agents run is heading in a direction I don't love. I figure I have to sit tight until it finishes before I can say anything?**

You don't have to wait. Steering mid-run is allowed: post a `user.message` event to `/v1/sessions/$SESSION_ID/events`, and the agent picks it up at the next turn boundary. The same event type also kicks off a session or resumes one.

```json
{"events":[{"type":"user.message","content":[{"type":"text","text":"..."}]}]}
```

To stop the current work and redirect the agent, put a `user.interrupt` event first and the message after it, in the same `events` array:

```json
{"events":[{"type":"user.interrupt"},
           {"type":"user.message","content":[{"type":"text","text":"..."}]}]}
```